How much of the network should a session's container reach? Claude Managed Agents offers two answers, chosen in the environment, the reusable template that containers are spun up from. One answer is everything except what a general safety blocklist excludes; that policy is called `unrestricted`. The other is nothing until the developer opts in, by listing hosts in `allowed_hosts` or enabling `allow_package_managers` or `allow_mcp_servers`; that policy is called `limited`.